`mcp_authentication_failed_error` has three triggers in Claude Managed Agents (beta). In the first, the Model Context Protocol (MCP) server rejected the credential from the attached vault, which is a registered collection of credentials. In the second, the server required authentication and no matching credential was configured. In the third, an OAuth token refresh failed. The type appears on a `session.error` event that names the affected server in `mcp_server_name`.